# Reading a Claude apps gateway load test

A load test of a Claude apps gateway run with `load_test_mode` differs from production in one way that matters for capacity planning, and it concerns the limit on how many requests a replica sends upstream at once.

| | Production | Load test with `load_test_mode` |
|---|---|---|
| Request arriving at the limit | Waits inside the gateway for a free slot | Does not wait at this limit |
| `client requests are open` warning | Logged | Still logged |

In production the wait is visible to the developer as a response that starts late or looks frozen. It can also turn into an error. On a `provider: anthropic` upstream, a request whose wait passes `timeouts.upstream_ttfb_ms` gives up on that upstream, and the result is a 502 unless a later upstream serves it. Because requests skip the wait under `load_test_mode`, good response times in the test do not show that production traffic at the same rate would avoid queuing.

The warning is the signal to look for. A replica that logs `client requests are open` during the test has more requests open than its limit, which is the condition that makes requests wait in production.

Before the run, predict where that point lies by dividing the limit by the average number of seconds a request stays open. At the default limit of 256 and a 10-second average, a replica fills at about 26 requests a second. With a 5-second average the same arithmetic gives about 51. Ramp the test through the predicted rate and compare it with the rate at which the warning first appears.